The owner of a landscaping design company switched off Claude's merged interface because his crew leads were used to the old one. He now asks whether waiting costs the team anything.

It costs them new features. On Claude Team plans, the separate chat and Cowork experience isn't planned to get any, apart from new model launches. New features are planned only for the unified Claude experience, where one conversation moves into a cloud session when a task needs to run code or work with files.

Anthropic recommends that organizations with it turned off turn it on before February 1, 2027, the day the separate experience ends for organizations without zero data retention. An Owner or Primary Owner does this by turning on Chat and Cowork unified in Organization settings > Capabilities, with Cloud code execution and file creation also on.